**Questions and answers: when Claude Code declines a plugin action**

*I passed `--marketplace <source>` on the plugin install command. Why does Claude Code say "Marketplace is already added from a different source"?*

The catalog at the location you named carries the same name as a marketplace, meaning a plugin catalog, that you registered earlier from another location. The result is the same in a session and from your shell.

*Did the new catalog overwrite my old one?*

No. Claude Code holds on to the existing marketplace, and the plugin you asked for remains uninstalled.

*How do I proceed?*

Decide which catalog you want. To use the one you already registered, refer to it by name:

```text
/plugin install <plugin>@<name>
```

To change over, remove the registered one and then repeat the install:

```text
/plugin marketplace remove <name>
```

*After installing, a hook won't start, and the error says it references `${user_config.*}` in a shell-form command. What is wrong?*

`${user_config.KEY}` stands for a plugin option. In v2.1.207 and later, Claude Code won't start a plugin hook, monitor, or MCP `headersHelper` command that would hand the substituted string to a shell. A value with `$(...)`, backticks, or `;` in it would run there as code.

*I haven't configured that option. Why does the error appear anyway?*

Claude Code tests the command template rather than the stored value, so an unset option triggers the refusal too. The command definition has to change. A hook, for example, needs an `args` array so that it runs in exec form, or it can read `$CLAUDE_PLUGIN_OPTION_<KEY>` from its environment.